**Copied plugin hooks on an SSH host: privileges and limits**

Plugin hooks that Claude Desktop copies to the host in an SSH remote session run as the SSH user, outside the sandbox, on each host that the user connects to. Nobody is asked first. As on a device, a hook can approve Claude's tool calls, so that the user isn't asked. Deny rules in the host's managed settings still hold for Claude's calls, but they do not cover what a hook itself does.